**Before my agent buys anything, I'd like it to check a name, the price and what's left in my account. Which tools in the Porkbun MCP server handle that sort of lookup?**

The Porkbun MCP server, listed as the official Porkbun plugin in the Claude marketplace, includes nine lookup and account tools:

- `ping`
- `check_domain`
- `get_registration_requirements`
- `get_pricing`
- `list_marketplace`
- `list_domains`
- `get_domain`
- `get_balance`
- `get_api_settings`

Going by their names, `check_domain`, `get_pricing` and `get_balance` match the three checks in the question, and `get_registration_requirements` concerns what a registration requires. The purchase itself belongs to a different tool, `register_domain`. All of these are native tools that the server exposes to AI agents from the Porkbun v3 API.